**How do I tell my Claude organization to trust GitHub Actions as an identity provider, from a Python script?**

Register GitHub Actions as a federation issuer, the Workload Identity Federation (WIF) resource that records an OIDC identity provider. Through the Admin API, the issuer URL is `https://token.actions.githubusercontent.com` and the signing keys are fetched by JWKS discovery. With an `org:admin` OAuth token available, the Python SDK call is:

```python
client = anthropic.Anthropic()

issuer = client.organization.federation.issuers.create(
    name="github-actions",
    issuer_url="https://token.actions.githubusercontent.com",
    jwks={"type": "discovery"},
)

print(f"id: {issuer.id}")
print(f"issuer_url: {issuer.issuer_url}")
```

The returned ID begins with `fdis_`. Next comes a federation rule, which takes that ID as `issuer_id`, binds the issuer to a service account, and sets the match conditions that a JWT has to satisfy.